`IMeetingAICompanionController` is the AI Companion controller in the Zoom Meeting SDK for Windows. The C++ example in the partner-built Zoom plugin for Claude includes `zoom_sdk.h`, takes an `IMeetingService*` from `SDKInterfaceWrap::GetInst().GetMeetingService()`, and calls `GetMeetingAICompanionController()` on it. `IsAICompanionEnabled()` reports status, while `GetAvailableFeatures()` returns an `IList<AICompanionFeature>*` that is iterated with `GetCount()` and `GetItem(i)`.

```cpp
#include "zoom_sdk.h"

IMeetingService* meetingService = SDKInterfaceWrap::GetInst().GetMeetingService();
IMeetingAICompanionController* aiController = meetingService->GetMeetingAICompanionController();

bool isEnabled = aiController->IsAICompanionEnabled();

IList<AICompanionFeature>* features = aiController->GetAvailableFeatures();
for (int i = 0; i < features->GetCount(); i++) {
    AICompanionFeature feature = features->GetItem(i);
    // Process feature
}
```